The `storage_not_ready` code, returned with a 503 error, tells you to try a Messages API request again in a minute. On Claude Platform, it can come back from a workspace that uses customer-owned storage in Enterprise Frontier Safeguards (EFS, in beta), for example while you're confirming that the bucket works. Those confirmation requests are test requests: send them with a credential for that workspace, and put no sensitive data in them.